# Handing a Slack channel to a new team: a conversation about Claude Tag

Two engineers at a Claude Enterprise organization discuss a channel that is changing owners. They manage it through the Claude Tag API, which is in beta and open only to such organizations.

**Priya:** The new team wants a blank configuration. I planned to remove the channel from Claude Tag and set it up again.

**Marcus:** That changes its `slch_` ID, and the old one will return `404`. Removal followed by setup is one of only two events that do that. The other is replacement, when someone sets a channel up again in claude.ai with read-only mode off.

**Priya:** Would its plugins and skills block the removal anyway?

**Marcus:** No, and neither would its channel managers. Claude being on would. The channel inherits "on" from the workspace, so you'd get `400` with `slack_channel_enabled` and nothing would be removed. You'd have to turn Claude off on the channel, not the workspace.

**Priya:** Is that true everywhere?

**Marcus:** Usually. An organization with a restricted compliance configuration, such as zero data retention, can't turn Claude off through the API, so its request removes the channel even with Claude on.

**Priya:** The new team also wants to keep the sessions and memory.

**Marcus:** Then reset it. Clear each setting, leaving out the reply mode, since that one can't be cleared. If `runner_pool_restricted` comes back, resend without the environment setting.

**Priya:** And afterward?

**Marcus:** Whether Claude is on becomes inherited. Any Claude Tag Bundles attached to the channel itself need their own step: detach each one.